**Q: Which of my project's files end up inside the hosted research agent's Docker image, and how do the Python deps get installed?**

In the Claude Cookbook's "Hosting your agent" notebook, the Dockerfile for the `research-agent` image (a Python Claude Agent SDK agent) installs dependencies first and copies in the code afterwards:

```dockerfile
COPY hosting/requirements.txt ./hosting/requirements.txt
RUN pip install --no-cache-dir -r hosting/requirements.txt
COPY research_agent/ ./research_agent/
COPY utils/ ./utils/
COPY hosting/server.py hosting/run_once.py hosting/entrypoint.sh ./hosting/
RUN chmod +x hosting/entrypoint.sh && touch hosting/__init__.py
```

The image therefore holds the `research_agent/` and `utils/` directories plus three hosting files. `server.py` is the FastAPI app for ongoing conversations, `run_once.py` sends a single prompt and exits, and `entrypoint.sh` is the container's entry script. The final step marks `entrypoint.sh` executable and creates an empty `hosting/__init__.py`.